**Four mistaken beliefs about advisors in Claude Managed Agents**

An advisor is a second model that the working model consults. Claude Managed Agents (CMA) sessions support one, and so does the Claude API through its advisor tool (beta). Developers who know the API tool can carry over assumptions that do not hold in CMA.

*"I add the advisor to the agent's tools."* In CMA the advisor is not a tool definition. The agent's `multiagent` block has an `advisor` member, and that member is set to `{"type": "enabled", "model": ...}`.

*"I can cap consultations with `max_uses`."* The CMA advisor has no `max_uses` option. It has no `max_tokens` or `caching` option either.

*"My parser should look for `advisor_tool_result`."* That block is how the Claude API tool returns advice. A CMA session delivers advice as thread events on its event stream, so that is where application code reads it.

*"Both products work the same way once configured."* The API tool comes with duties tied to its request format. It is called through `client.beta.messages.create(...)` with `betas=["advisor-tool-2026-03-01"]`, or with the same identifier in the `anthropic-beta` header. On each following turn, the application puts the entire prior `response.content` back into `messages`, including its `advisor_tool_result` blocks. The beta identifier has to stay on later requests even once the tool is gone from `tools`, so that those blocks are accepted. A CMA advisor's advice does not arrive in such blocks.